**Q: I got a 400 saying "prompt is too long" from the Claude API. I thought recent models accepted oversized requests and simply stopped early. Is something broken?**

Nothing is broken; two different cases are being mixed up. When the input alone already exceeds the model's context window, the API returns a 400 `invalid_request_error` with the message "prompt is too long". This happens on every model, recent ones included.

The behavior you remember applies when the input fits but input tokens plus `max_tokens` exceed the window. Claude 4.5 models and newer accept that request and stop with `stop_reason: "model_context_window_exceeded"` if generation reaches the limit. Your error means the input itself has to shrink. The token counting API can estimate its token usage before you send it.